The template environment file for a recycling-guide chatbot ships with a placeholder line, and the project's start script exports everything in it:

```sh
ANTHROPIC_API_KEY=""
```

A new contributor signs in with `ant auth login`, leaves the placeholder blank and expects the saved login profile to take over. It doesn't. For the `ant` CLI, Anthropic's command-line client for the Claude API, an empty `ANTHROPIC_API_KEY` still wins its precedence slot ahead of the profile, and the request authenticates with an empty key.

The variable has to be unset, so the contributor deletes the line from the file and clears it from the open shell. A single command can also drop it:

```sh
env -u ANTHROPIC_API_KEY -u ANTHROPIC_AUTH_TOKEN ant models list
```

`ant auth status` shows which credential source won.